**Removing Claude Desktop and its repository entry from Ubuntu or Debian**

How much cleanup the Claude desktop app (Linux beta) needs depends on who registered Anthropic's apt repository. When the package registered it, uninstalling takes away the app, that repository entry and the signing key together, all through `sudo apt remove claude-desktop`. When you wrote the repository entry by hand, delete it as well after uninstalling, using `sudo rm /etc/apt/sources.list.d/claude-desktop.list`.